The templates in the `client-letter` skill, part of the legal-clinic plugin in Anthropic's anthropics/claude-for-legal repository, close with a generic sign-off. It gives the student's name, the student's status, the supervising attorney, and the clinic's name, phone and hours:

```markdown
[Student name]
Law Student, Certified Legal Intern
Under the supervision of [Supervising Attorney]
[Clinic name] | [phone] | [hours]
```

The skill says to conform this form to the jurisdiction's student practice rule before sending.